**I have a pile of company website domains and nothing else about them. What can the Apollo.io connector in Claude fill in, and do I have to go one by one?**

Website domains are the input that the Apollo.io connector for Claude uses to enrich companies, that is, to add details about them. From a domain it can find industry, headcount, revenue, and funding details. According to Apollo's listing in the Claude marketplace, this works either one at a time or in batches, so a pile of domains does not have to be handled individually. A single company can be looked up by its domain, and a whole group can be enriched together.